**Shift handoff: unfinished delete of an upgraded project**

*Task.* Remove a large claude.ai project with Delete project in the Compliance API. We are a Claude Enterprise organization, and the project is in the new projects experience after an upgrade from a classic project.

*State.* Exports of the sessions, the attachments and the owner's chats finished before the first call. Two calls so far, each ending in a 503 with no error code. Get project details still returns the project, so it is not deleted yet.

*What you need to know.*

1. Do not treat the project as intact. A 503 of this kind, like a 429, can come after some sessions are deleted, and those sessions stay deleted. Needing several calls is expected for a project with many sessions.
2. Read the headers before each repeat. Neither 503 had `x-should-retry: false`, which is why retrying with backoff was correct. If a later 5xx or 429 includes that header, do not repeat the call.
3. Our export lists sessions from before the upgrade. The API shows them under the new project until the delete, but appearing in that list does not mean the delete will remove them. They can remain, so do not mark them as deleted in the tracker.
4. Several users attached files to messages in this project. The project keeps its own copy of each such file. Deleting the project can leave the file that the user uploaded, and the same holds if someone deletes only the project's copy with Delete file.

*Finished when.* A call returns 200, or a response tells us to stop and we record the project's status from Get project details.